Disabling a tool is the way to remove it entirely from a Claude Managed Agents (beta) agent. Setting a permission policy does a different job. The policies `auto`, `always_ask` and `always_allow` control when a tool that is enabled runs, so a tool under any of them is still part of the agent. Use a policy to govern a tool's calls, and disable the tool when the agent shouldn't have it at all.